Entries in `availableModels`, the model allowlist that administrators set for Claude Code, come in three forms:

* A model family, such as `sonnet`
* A version prefix, such as `claude-sonnet-4-5`
* A full model ID, such as `claude-sonnet-4-5-20250929`

A version prefix reaches further than the version it spells out, because it also matches later model IDs that extend it with another segment. As a result, `claude-fable-5` permits Fable 5, Fable 5.1, and Fable 5.2. The longer `claude-fable-5-1` permits Fable 5.1 only.